**Cowork keeps its skills but loses app-managed plugins**

Skills remain usable in a Cowork session on the user's machine even when the Claude desktop app holds back the plugins it manages. That covers skills contained in the withheld plugins as well as skills enabled on the user's claude.ai account. The app holds the plugins back once `disableSideloadFlags` has been deployed to the device by MDM, OS-level policy or a managed settings file. Claude Desktop releases older than v1.44121.0 handled this differently, and the Cowork session failed at startup.